**Where `fast_mode_state` and `fast_mode_disabled_reason` appear**

`fast_mode_state` (`"on"`, `"off"` or `"cooldown"`) and `fast_mode_disabled_reason` (the code for the check that blocked fast mode) are a pair of fields in the TypeScript Agent SDK. They are on `SDKResultMessage`, and the same pair is also on `SDKSystemMessage` and on `SDKControlInitializeResponse`. Because of those two additional places, an app can read the fast mode state before the first turn.